**`tool_reference` blocks in a late result: allowed?**

No. With async tools on the Claude API, a running result (a `tool_result` block with `"status": "running"`) and a late result (one sent afterward for the same `tool_use_id`) can't contain `tool_reference` blocks. That is the one difference in `content` rules. Otherwise, both kinds follow the rules for any `tool_result` block.

If a call's output includes `tool_reference` blocks, don't answer that call with a running result. Let the tool finish, then send the blocks in one final result as the call's first result. Nothing in a tool's definition marks it as async, so you can make this choice for each call.